Code review is the only thing stopping someone at a theater-ticketing support bot from calling a Claude model that keeps prompts. The team wants Amazon Bedrock itself to refuse such calls in the AWS account serving its qualifying venues.

Retention mode `none`, part of zero data retention (ZDR) setup, makes Amazon Bedrock block any model that would store requests or responses. For the `bedrock-runtime` endpoint:

```bash
aws bedrock put-account-data-retention --mode none --region us-east-1
```

Repeat it in every AWS region in use, after noting the current mode. Conditions apply:

* Use it only in accounts that have ZDR.
* Skip it if a checked model's `allowed_modes` lacks `none`, and contact the Anthropic account team.
* Skip it where the account or project serves Claude Fable, which `none` can block, and contact the team.
* Ask the team first if the account or a project is set up for Enterprise Frontier Safeguards.